Columns faked with pipes or tabs, thumbnail-sized charts and tables, text that is hard to read against its background, mismatched bullets within a slide section, uneven font sizes across same-level boxes, and content running past the slide edge are all faults to catch before a pitch deck is delivered. Real table objects and visuals that fill their designated areas are expected. These checks sit under Formatting in the Final Quality Checklist of the pitch-deck skill, published in Anthropic's anthropics/financial-services repository for filling investment banking PowerPoint templates.